The Claude Console keeps rejecting a hand-built Amazon S3 bucket at a public aquarium, whose developer is connecting it for a visitor Q&A assistant. Encryption is on, using the key's bare ID, and she added a rule that clears objects after 90 days.

Each choice fails **Test setup**, the check for customer-owned storage in Enterprise Frontier Safeguards (EFS, in beta), which keeps Sealed Safety Data in your own bucket.

The bucket's default encryption must name the KMS key by its key ARN. An alias name, an alias ARN or a bare key ID fails the test.

Lifecycle rules are checked against the CloudFormation template from the **Connect storage** dialog. The test fails if one of the template's required rules is missing or if another rule expires objects. She should switch to the key ARN, remove her 90-day rule, and keep only the template's rules.